**Q: Fullscreen mode in Claude Code leaves leftover bits of old text on my screen, and some of them are in the wrong place. Any fix?**

Set the environment variable `CLAUDE_CODE_ALT_SCREEN_FULL_REPAINT` to `1`. Fullscreen rendering normally sends incremental updates to the terminal. With the variable on, Claude Code repaints the entire screen on every frame, which is the option to use when you see stale or misplaced text fragments.

```bash
export CLAUDE_CODE_ALT_SCREEN_FULL_REPAINT=1
claude
```

In Windows PowerShell, the equivalent assignment is `$env:CLAUDE_CODE_ALT_SCREEN_FULL_REPAINT = "1"`. For background sessions and agent view on Windows, Claude Code enables full repainting automatically.